**A teammate insists Claude Haiku 5.5 never errors on mismatched thinking; another swears it always does. Who's right?**

Neither, in general. Claude Haiku 5.5 has preserved thinking, so requests that send its thinking blocks back to it get a prefix check against the `system`, `tools`, and earlier messages recorded when each block was produced. It belongs to the group marked "Possible 400 error", together with Claude Fable 5.1, Claude Opus 5.5, and Claude Sonnet 5.5. With `prefix_mismatch_behavior` unset, a request that fails the check on these four models is either rejected with a 400 error or returns no error. For a fixed outcome, set that option, which comes with the beta header `thinking-binding-controls-2026-08-01`.